**`GET /v1/messages/batches`**

The endpoint `GET /v1/messages/batches` belongs to the Claude API's beta Message Batches API and lists all Message Batches within a Workspace. A Message Batch is a batch of Message creation requests. The list is ordered by creation time, with the most recently created batches returned first. It shares its path with the batch creation endpoint but uses GET rather than POST.

```
GET /v1/messages/batches
```